The PayPal-QuickBooks auto-sync, if a user has it enabled, means that PayPal transactions already appear in the QuickBooks transaction register. The month-end-prep skill in Anthropic's small-business plugin warns Claude not to double-count those transactions during reconciliation, which is Step 3 of the skill. Before matching, Claude is told to check whether the QuickBooks deposit lines have "PayPal" in the account or the memo.